**I want to cap the turns, choose a model and load my MCP servers in one Claude Code GitHub Action step. Do I repeat `claude_args` three times?**

No, write it once and put all three CLI arguments into the same string, separated by spaces:

```yaml
claude_args: "--max-turns 5 --model claude-sonnet-5 --mcp-config /path/to/config.json"
```

That line goes under `with:` in your `anthropics/claude-code-action` step. Reading it from left to right, `--max-turns 5` limits the run to five conversation turns, `--model claude-sonnet-5` picks the model, and `--mcp-config /path/to/config.json` points Claude Code at your MCP configuration. Swap the placeholder path for the location of your own file. Any other Claude Code CLI argument can join the same string.